Diego pasted a server address into his configuration and the connection failed, with nothing obvious to explain it. His IT administrator, meanwhile, was checking where the placeholder variables in the company's list of approved servers get their values.

Claude Code 2.1.219 addressed both. When an MCP server fails to connect, `claude mcp list` and `/mcp` now show the HTTP status and the error text. The release also added a warning for MCP config values that carry hidden leading or trailing whitespace, which Diego could check for in his pasted value.

For the administrator, the change concerns `${VAR}` entries in managed MCP allowlists and denylists. As of 2.1.219 they resolve from the startup environment and from managed-settings env. They no longer resolve from settings-file env, as they did before.